Server-only turns in the Claude API, where every call is to a tool the API runs, such as web search or web fetch, ask for no `tool_result` blocks from your code. The result blocks are normally in the response already. Occasionally such a turn comes back suspended, for example with `stop_reason` set to `pause_turn`; re-send it as-is to continue. With the Resumable Messages beta enabled, a `pause_turn` response is continued with its resumption token.